Per-message effort and a closing line in the user message are two ways to redirect adaptive thinking, Claude's own choice of how much to reason, once a cached conversation is under way. Per-message effort fits when the right depth changes partway through. The closing line steers a single turn and leaves the cached prompt as it is. End the user message with `Please think hard before responding.` for more thinking, or with `Answer directly without deliberating.` for less.